Priya builds a reporting tool for a property management firm on Claude through Amazon Bedrock. Her prompt template pastes tenant emails, maintenance logs and her own instructions into one long block of text, and the replies sometimes treat a log entry as if it were part of an email.

This is a structure problem. When a prompt holds a lot of content, Claude can sometimes struggle to tell which pieces of text belong together or what each part represents. XML tags, which are named opening and closing markers placed around a piece of text, are a simple way to add structure and clarity. They help most when large amounts of data are interpolated, meaning inserted into the template through variables. Priya wraps each input in its own pair:

```
<tenant_emails>
{tenant_emails}
</tenant_emails>

<maintenance_logs>
{maintenance_logs}
</maintenance_logs>
```